**Timeline of a restock order in the inventory-planner skill**

In Anthropic's Small Business plugin, the inventory-planner skill tells Claude what to do at each stage of a restock order.

**Before any drafting.** Claude states what the proposed purchase orders (POs) will cost in dollars and only then asks whether to draft them. The owner is weighing cash, which unit counts alone cannot show.

**At approval.** Claude seeks a yes for each vendor separately. One vendor's order may be wanted today and another's next week, and the skill cautions that an all-or-nothing request over the whole buy list gets a no.

**Before the vendor email is written.** Claude reads `../../../shared/voice-profile.md`, the shared voice profile. The message carries the owner's name and goes to someone the owner has a real relationship with, which a software-sounding note would damage.

**When the vendor replies with a substitution or a partial.** Days of cover, the number of days the stock will last, is worked out again from what is actually arriving instead of from the original order. Claude reports the gap and says whether the stockout date changes.

**Between orders.** If Google Calendar is connected, Claude offers a recurring block for reviewing restocks, weekly or biweekly according to lead times. The skill reasons that an owner who looks at the buy list every Tuesday for twenty minutes rarely stocks out, while one who looks only when a customer asks for something already has the problem. Claude makes the offer a single time and does not repeat it if the owner declines.